Matthias, an SRE whose company uses Datadog's `api.datadoghq.eu` site, is pasting a valid key into the Claude Tag connect form so Claude can read metrics from Slack. The form already has a host filled in, and he nearly clicks **Connect** without looking at it.

He should check it first. Some services prefill a default host that may not match the account's region. A Datadog key works only against the account's own Datadog site, like `api.datadoghq.com` or `api.datadoghq.eu`, so the wrong host means the key won't work.

Before saving, Matthias reviews **Allowed websites**, the list of hosts the credential may be sent to. If the prefilled host differs from his account's, he replaces it with `api.datadoghq.eu`. Replacing is the right move, as opposed to adding his host alongside the prefilled one.